**Design Note: Compaction for a Long-Running Claude Mythos 5.2 Session**

**Problem.** Our sessions outgrow their context, and the client compacts them by replacing history with a summary. Claude Mythos 5.2 has preserved thinking: the Claude API validates each replayed `thinking` block against the prefix (system prompt, tools and earlier messages) that produced it. Keeping recent turns after replacing older ones leaves their thinking attached to a prefix that no longer exists.

**Classification.** Tail-kept compaction is a tier 3, or recurring, cause. So is background compaction, where a second request produces the summary while the session goes on and the result is swapped in later. Rolling truncation and a pinned document rewritten every turn complete the tier.

**Option A, no beta.** The client has no append-only way to do these things without `compact-2026-09-04`. We could send `drop_block` from the swap onward, which makes the API drop unmatched reasoning in place of failing the request, or we could strip the thinking from the turns we keep. The recommended shape is simple compaction performed synchronously.

**Option B, `compact-2026-09-04`.** This beta provides on-demand compaction. With it, keep-tail and background compaction both become append-only.

**Rejected.** Pruning old tool results, snipping history or deleting content after a cache breakpoint to cut cost is tier 4, which has no workaround and has to stop. A missing predecessor and an unrecorded strip-and-retry fall in that tier too. Removal of a secret, personal data or injected text remains required despite this.

**Next step.** Measure how much reasoning the current scheme drops, then choose between A and B.